For revenue metrics in a subscription business, an assistant connected to ChartMogul through the Claude marketplace has seven dedicated tools. Two carry "movements" in their names: `MRR_movements` and `CMRR_movements`. The other five are `MRR_and_ARR`, `CMRR`, `ARPA`, `ASP` and `LTV`. All of them appear in the tool list of the ChartMogul plugin.